**Take inventory of Claude organizations first**

Leaving an organization unlinked keeps it from using the safeguards, while linking one by mistake is something the company can't undo itself. A brand-new organization adds a timing detail: the Verification Portal usually creates it at the moment the company accepts the terms. For these reasons, a Claude Platform company decides which organizations to link and which to create before it starts setup for Enterprise Frontier Safeguards (EFS), which is in beta.